No new key, no new scope, no changed setting and no client update: a Claude Enterprise team can start pulling session transcripts without any of these if its integration already reads chats, files, or projects through the Compliance API. The reason is that the session endpoints require the credential those endpoints already use, a Compliance Access Key scoped to `read:compliance_user_data`.